The `tres-report-analyzer` skill in the TRES Finance plugin for Claude Code defines the last two groups of its findings summary for TRES Finance report exports. "Notable items" are the largest transactions, top holdings and biggest movers, which the skill describes as "things worth knowing." "Action items" are specific things that the user should investigate or fix, and Claude lists them only if there are any.